**Troubleshooting: odd failures in an eval's trial run**

These entries apply to a trial run of an eval for a Claude API application, before the full pass. The grader is whatever converts an output to a score: a string match, a test or an LLM judge.

**Problem: several outputs marked wrong look right.**
Read a handful of the failed outputs by hand. When more than roughly one in ten turn out to be grader errors, fix the grader before any full pass. Three mistaken verdicts among twenty failures, for instance, is over the line. Skipping the fix means that the comparison partly measures which variant fits the grader's blind spots.

**Problem: re-scoring a saved output changes its grade.**
The grader is not deterministic. Passing the same output through it twice is the test for this. The difference is grader variance, which adds to the model's own variance, so measure it and include it in the report.

**Problem: the longest outputs all score as failures.**
Check whether the grader truncated them, timed out or crashed. It must handle the longest output that a model might produce. A crash belongs in the results as `status: error`, and it should not be scored as a failure by the model.

**Problem: the wordier variant wins nearly every judged comparison.**
This may be verbosity bias. LLM judges reliably prefer longer answers unless told otherwise. Add an instruction to the judge prompt that length is not to be rewarded for its own sake, then judge the comparisons again.